**The same harvest log, attached again and again**

A vineyard management app lets growers ask many questions about one season's harvest log. Each question re-sends the entire file. When a grower asks for a cleaned-up spreadsheet, the developer has no tidy way to hand back an actual file.

The Claude Files API solves both halves. On the way in, you upload a file once and refer to it by its `file_id` in later requests, so the log no longer travels with every question.

On the way out, the Files API lets you download files that skills or the code execution tool create. Skills are reusable packages of instructions that Claude uses when they are relevant to a task. If a skill or the code execution tool produces the cleaned-up spreadsheet, the app downloads it through the Files API and offers it to the grower.